**Q: Curious why a crypto company like Coinbase went with Anthropic. Did they say what convinced them or what they're hoping to do with Claude?**

Coinbase explained its reasons in a testimonial on Anthropic's financial services page. It said Anthropic's multi-cloud solution stood out for scale, performance and security, and that "It exceeded our performance benchmarks and met all our security requirements, making it the ideal solution." On its hopes, Coinbase said: "We think Claude will help Coinbase build solutions for different customer segments and bring a billion customers to the crypto economy." The benchmark and security results are Coinbase's own account, and the billion customers figure is Coinbase's expectation rather than a reported outcome.